**The `bot_notification` handler in the Zoom plugin's sample Team Chat bot**

`bot_notification` is the webhook event handled by the sample Team Chat bot in the Zoom plugin of Anthropic's knowledge-work-plugins repository. The handler reads `toJid`, `cmd` and `accountId` from the payload, passes `cmd` to the LLM with `callClaude`, and runs `parseIntent` on the reply. A `create_meeting` type leads to `handleCreateMeeting`; anything else sends the LLM's reply as text.

```javascript
case 'bot_notification': {
  const { toJid, cmd, accountId } = payload;
  const llmResponse = await callClaude(cmd);
  const intent = parseIntent(llmResponse);

  if (intent.type === 'create_meeting') {
    await handleCreateMeeting(toJid, accountId, intent);
  } else {
    await sendTextMessage(toJid, accountId, llmResponse);
  }
}
```